**Fully automating a gauge-reading pipeline**

A factory wants Claude Sonnet 5.6 to read gauge photos with zero tolerance for error and no staff involved. That design goes against Anthropic's advice for Claude vision. Image readings should always be checked carefully, above all when the stakes are high. Where a job demands perfect precision, or where the image analysis is sensitive, Claude should be used only with human oversight.